`anthropic.OutputConfigParam` fills the `OutputConfig` field of `anthropic.MessageNewParams` in the Claude Go SDK. For structured outputs, where Claude's response follows a JSON schema, its `Format` is an `anthropic.JSONOutputFormatParam`, and the raw schema goes into `Schema` as a `map[string]any`. The call that sends everything is `client.Messages.New`, shown here with Claude Opus 5.6.

```go
client := anthropic.NewClient()

message, _ := client.Messages.New(context.TODO(), anthropic.MessageNewParams{
	Model:     anthropic.ModelClaudeOpus5_6,
	MaxTokens: 1024,
	Messages: []anthropic.MessageParam{
		anthropic.NewUserMessage(anthropic.NewTextBlock("Extract the city: the meeting is in Lisbon.")),
	},
	OutputConfig: anthropic.OutputConfigParam{
		Format: anthropic.JSONOutputFormatParam{
			Schema: map[string]any{
				"type":                 "object",
				"properties":           map[string]any{"city": map[string]string{"type": "string"}},
				"required":             []string{"city"},
				"additionalProperties": false,
			},
		},
	},
})
```